Two different mistakes produce two different errors when fetching content from the Claude Files API. Asking for a document that your own application uploaded yields a 400, because uploads can't be downloaded; the operation is reserved for files made by skills or the code execution tool. Asking for a file whose expiration time, reported as `expires_at`, has arrived yields a 404. When debugging a failed call to `GET /v1/files/{file_id}/content`, read the status first and then check either where the file came from or whether it has expired.